**The Claude Console tells me I don't have permission to create an API key. What exactly should I ask my admin for?**

Go to an organization admin, who has three ways to help. The same applies when **Create key** is missing or disabled.

- They can change your role to one that can create the Developer API key you need.
- They can change the key creation settings, which are on the Security page of the Claude Console and may be turned off.
- They can create a service account key for your workload.

Tell them what the key is for. A shared or unattended workload that has to use a key should get a service account key anyway, and only organization admins can create those.